**Prompt wording as a hidden cost after a Claude model migration**

Text tuned for an older Claude model can push a newer model to do more work than the task needs, and that work is billed. Anthropic's support-desk evaluation showed the effect: cost per ticket was noticeably higher with unaudited prompts while accuracy stayed flat, and auditing lowered the cost and raised accuracy in one migration. Unless the prompt surface is small and was audited recently, reviewing it is part of a cost pass. The tool for this is the `prompt-audit` subcommand of `/claude-api`, whose output is a report plus a proposed diff.